The shopify-email-automations skill, part of the Shopify Sales & CRO Skills - Automations.app plugin in the Claude marketplace, plans email flows for Shopify stores. It covers welcome, cart or checkout recovery, post-purchase and win-back flows, tailored to the merchant's storefront URL and consent rules. The elements it addresses include triggers, eligibility, delays, exits and copy.